**The matter-workspace skill: no conflicts check, no retention enforcement**

The matter-workspace skill in Anthropic's claude-for-legal product-legal plugin manages separate folders for matters, meaning client engagements. It does not run a conflicts check. The skill treats conflicts as the practitioner's or firm's job, and its intake interview captures only what the user declares. Nor does it enforce retention: closing a matter archives it rather than deleting it, and retention policy is out of scope for the skill.